**Q: We routed Web Fetch through our own MCP server and now want web fetching gone. Can I just delete the `replacesBuiltinTools` line?**

That isn't enough. In Claude Desktop on third-party (3P), if you remove only `replacesBuiltinTools`, Claude can still call your fetch tool like any other MCP tool. Turning Web Fetch off takes two steps:

1. List `"WebFetch"` in `disabledBuiltinTools`.
2. Either remove the server's entry from `managedMcpServers`, or set your tool to `"blocked"` in the entry's `toolPolicy`.

The first step alone doesn't work either, because sessions that use your tool keep Web Fetch despite the `disabledBuiltinTools` entry. An empty `allowedEgressHosts` list won't stop these fetches, since the allowlist doesn't limit requests that your server makes.